# Pull request review: a small config change that became a large diff

**Context.** An agent running Claude Fable 5.1 was asked to add a `--quiet` flag to a command-line tool. The flag works. The comments below concern everything else in the diff.

**Comment 1, `cli/format.py`.** The ticket never mentions date formatting, yet a bug there was fixed. Claude Fable 5.1 does this at times with open-ended features: it delivers the request and may also repair nearby code or extend behavior nobody mentioned. It follows explicit direction about what to leave out, so the fix belongs in the agent's prompt.

**Comment 2, `tests/`.** Four new test files arrived for one flag, and two look like scratch checks. The agent may verify however it likes, but throwaway checks should not become permanent files. Anthropic's suggested scope instruction includes this rule:

```text
Commit tests only where the task asks for them or this repository already keeps tests for this kind of change, sized like the neighboring test files — roughly one focused test per stated behavior — and don't turn scratch checks into additional permanent test files.
```

**Comment 3, agent log for `cli/main.py`.** The agent regenerated this long file to alter a few lines. Claude Fable 5.1 rewrites whole text files more readily than Claude Fable 5. The result is usually identical to what a targeted edit would give, but a rewrite costs extra output tokens and time unless the file is short or mostly changing. Append this to the system prompt or the first user message:

```text
The number of tokens used to edit files is best minimized, all else being equal. Therefore, when it will not affect the end result, try to surgically edit a file rather than rewrite the entire thing.
```

With that text in place, Claude Fable 5.1 matches Claude Fable 5's behavior on small and medium changes.